Chat and Cowork were brought together into a single experience for Claude Enterprise organizations, first in a public beta and then as a generally available release. That combined experience is named Unified Claude. The move from public beta to general availability was announced by Anthropic in its Claude changelog, in an entry categorized for IT and admins.